Log files from a fleet of vending machines grow to many thousands of lines. A maintenance agent built on Claude opens them to look for coin-jam patterns, and the developer wrote a wrapper that chops each file before Claude views it. She would like a setting that governs the cutoff in place of her own chopping code.

Anthropic released such a setting on July 28, 2025 with `text_editor_20250728`, an updated version of the text editor tool. It added a parameter named `max_characters`, which controls the truncation length when viewing large files. The parameter is optional, so the tool can be used without it. The same version also fixed some issues from the previous versions. For the vending-machine agent, the step is to adopt `text_editor_20250728` and set `max_characters` to the length she wants a file view truncated at.